**Quick limits check for Claude Managed Agents: how much can I attach to one session?** Planning a migration job with 1,200 data files, three repos and a couple of memory stores.

The repos and memory stores fit, but the files don't. A session accepts at most 999 file resources, so 1,200 individual files are over the cap and would need splitting, for instance across two sessions. Resources of `type: "memory_store"`, which hold persistent memory across sessions, are capped at 8 per session, so two is fine. Several GitHub repositories can be attached to the same session, which covers your three. Both numeric caps count per session, and resources are resolved on the create call.